**Your own application is outside the reach of a pause**

Pausing an agent on a self-hosted Claude Managed Agents server doesn't shut down the code you run yourself. Your application can still begin a custom tool call after the agent's status has become `paused`, so it has to be stopped separately. The session history also can't give a full account of what happened next: a web search or web fetch may run and leave no entry there, and an MCP tool listing may be retried. The records kept by each tool are the place to confirm such activity.